**Briefing for teams already tracing Claude Code or Cowork**

*What changed.* Anthropic announced agent observability on the Claude Platform on October 14, 2026. OpenTelemetry traces, which record the steps an agent takes in a standard format, became available from Claude Managed Agents, the Messages API, and Anthropic SDKs.

*Why it matters to this audience.* Some teams were already sending traces from Claude Code or Cowork to an observability tool. For those teams, the agents they build on the Claude Platform can appear in that same place, alongside the traces they were collecting before.

*Mixed-provider setups.* Claude traces follow the OpenTelemetry GenAI semantic conventions, which give generative AI trace data a common vocabulary. The practical result is that the same tools and dashboards handle Claude's data and data from other providers.

*Release status.* The feature was in public beta on the date it was announced.

*How Anthropic suggested using it.* The company presented tracing as the starting point for trusting an agent with greater access, naming model calls, tool use, and MCP server calls as the things to trace. Its recommendation was to look over an agent's traces and expand what the agent may reach as its reliability is demonstrated.